**Q: How do I put a number on how good our forecasts have been?**

The variance-analysis skill in Anthropic's finance plugin defines two measures:

```
Forecast Accuracy = 1 - |Actual - Forecast| / |Actual|

MAPE (Mean Absolute Percentage Error) = Average of |Actual - Forecast| / |Actual| across periods
```

Forecast Accuracy takes the absolute miss as a share of the actual amount and subtracts it from 1. MAPE averages that same error ratio across periods. Both divide by the actual, not the forecast.

The skill recommends tracking accuracy over time to improve planning. Its table has a row for each period (Jan, Feb and so on) with Forecast, Actual, Variance and Accuracy columns, and a closing average row for MAPE.